**Claude Models on Google Cloud (Anthropic managed): credential kinds**

Claude Models on Google Cloud (Anthropic managed) can be connected two ways in the Enterprise Admin Console for Claude Desktop 3P. In-app Google sign-in uses **Interactive sign-in**, requires Claude Desktop 19.28495.1 or later, and takes a **Google OAuth client ID** and **Google OAuth client secret** from your own Desktop-app OAuth client. The gcloud CLI route uses **Cloud vendor profile**, with **GCP credentials file path** left empty so that each user's gcloud sign-in is used.